**Cookbook recipe: the second half of a tool-based retrieval turn (Python SDK, claude-opus-5)**

A custom tool can hand Claude `search_result` blocks, which are citable passages from your own content. On the Claude Messages API this takes two requests. This recipe assumes the first is done: `response` came from `client.messages.create` with `tools=[knowledge_base_tool]` and a `messages` list (typed `list[MessageParam]`) holding the user's question.

```python
from anthropic.types import (
    MessageParam, TextBlockParam, SearchResultBlockParam, ToolResultBlockParam,
)

def search_knowledge_base(query):
    return [
        SearchResultBlockParam(
            type="search_result",
            source="kb://article-1234",
            title="Returns window",
            content=[TextBlockParam(type="text", text="Returns are accepted with a receipt.")],
            citations={"enabled": True},
        )
    ]

tool_use = next((block for block in response.content if block.type == "tool_use"), None)
if tool_use is not None:
    hits = search_knowledge_base(tool_use.input["query"])
    messages.append({"role": "assistant", "content": response.content})
    messages.append({
        "role": "user",
        "content": [ToolResultBlockParam(type="tool_result", tool_use_id=tool_use.id, content=hits)],
    })
    final_response = client.messages.create(
        model="claude-opus-5", max_tokens=1024, messages=messages
    )
```

All four typed helpers come from `anthropic.types`. The list of `SearchResultBlockParam` objects becomes the `content` of the `ToolResultBlockParam` as it is, with no conversion in between.

The `next(...)` expression scans the response because the `tool_use` block, which holds Claude's request to run the tool, doesn't always come first. It yields `None` when no such block exists, hence the guard. From the block you need two values: `tool_use.input["query"]` drives the search, and `tool_use.id` goes into `tool_use_id` on the reply.

Order matters in the two appends. Claude's assistant turn goes in first and the user message with the tool result follows, and the second request sends that same extended list.